A technical writer is browsing Anthropic's example material for Claude Managed Agents, Anthropic's hosted runtime for stateful, tool-using agents. She wants a sample of team knowledge that came from people chatting rather than from a recorded session, and she assumes a folder named `transcripts` holds only transcripts.

One file there is different. In the anthropics/claude-cookbooks GitHub repository, `managed_agents/example_data/memory_distill/transcripts/00-maintainer-notes.md` opens with the line "Not a transcript: a developer copied these out of a team chat so the memory would have them." Its title says the notes come from the maintainers' channel of tidewick, a sample project, and were pasted by hand.

The body is a bulleted list. Six maintainer decisions carry dates from 2026-01-14 to 2026-03-03. A final undated item is an open question with no decision: whether predictions should carry the station's datum in their output, marked "Leaning yes."